A trial protocol has to state which participants count in each analysis. In drafts from Anthropic's clinical-trial-protocol skill (anthropics/healthcare), primary efficacy is analyzed in the Intent-to-Treat population, or in the modified Intent-to-Treat population where that is specified. Safety is analyzed in the Safety population, and supportive efficacy analyses use the Per-Protocol population. The modified Intent-to-Treat and Evaluable populations are defined only when applicable. These definitions make up roughly 50 lines of protocol Section 9.3, Populations for Analyses, which the Step 4 file `04-protocol-operations.md` instructs Claude to produce.